To carry its Claude-based agent architecture past migration and into managed services, Caylent runs Claude on Amazon Bedrock AgentCore. The architecture is the one behind Caylent Accelerate, the agentic delivery system the consultancy built for customer migrations. The resulting managed services offering is named Accelerate for Agentic Cloud Operations, and Anthropic's Caylent case study described it as new.